**Claude Code documentation MCP server**

The Claude Code documentation MCP server is a hosted Model Context Protocol server located at `https://code.claude.com/docs/mcp`. It provides full-text search over the Claude Code docs. Connecting to it involves no authentication and no special configuration, which makes it a good first server for testing how MCP setup works in Claude Code. This terminal command registers it under the name `claude-code-docs`:

```bash
claude mcp add --transport http claude-code-docs https://code.claude.com/docs/mcp
```